**Whose shell does Claude's bash tool use?**

*Q: If I give Claude the bash tool via the API, do the commands run in some Anthropic container?*

A: No, your application runs the shell. Bash on Claude Platform is a client tool, which means that it runs where your code runs. It gives Claude a persistent bash shell for executing commands. Anthropic's contribution is the schema, which is published and built into Claude, so you don't define it yourself. If you want Anthropic to do the executing, look at code execution. That one is a server tool, where Claude writes Python and Anthropic runs it in a sandbox on its own infrastructure.